**I began my Zoom bot as User-managed and now want to flip it to Admin-managed. I figure I should go back over my scopes and features afterward. Is that really needed?**

It is. A Zoom app's management type, either Admin-managed or User-managed, affects which features and scopes are available to the app. Because of this, the Team Chat setup guide in the Zoom plugin from Anthropic's `knowledge-work-plugins` repository says that if you change the type later, you should reconfirm the features and scopes you had selected. After switching the type, which is set on the Basic Info page, review both your feature selections and your scopes.